**Q: The first call with my new JSON schema is noticeably slower than the ones after it. Am I doing something wrong?**

That delay is expected. Structured outputs, the Claude API feature that holds a response to a JSON schema, must compile a schema the first time it appears, and this one-time cost adds latency to that first request. Later requests with the same schema use a 24-hour cache.

Two models depart from that pattern. Claude Opus 5.6 and Claude Sonnet 5.6 can compile the same JSON output schema again on a later request, so a repeated schema is not certain to skip the delay. When compiling happens often on these two models, the API can return a 429 or a 529 error.